**Some of our customers won't qualify for Enterprise Frontier Safeguards. Can their Claude requests share the workspace where we've enabled it?**

They can't. A customer who isn't eligible doesn't get Enterprise Frontier Safeguards (EFS) through your platform, so their requests go through a separate workspace that has EFS turned off.

It helps to know how EFS is scoped: it applies to every request in a workspace that has it on. A single EFS workspace can carry requests from many customers, each tagged with a user profile ID that tells Anthropic whose traffic it is, but ineligible customers belong in the other workspace. Offering EFS to customers is a beta capability that requires Anthropic's approval.